Every field can be correct and Anthropic can still count a Safety Case as unanswered in Enterprise Frontier Safeguards (beta). One cause is a byte order mark in the response file, the JSON in which your team reports its findings on the investigated messages. The mark alone invalidates the file, leaving the case without a response, and no error is sent. A known origin of the mark is Windows PowerShell 5.1, which adds it.